Business hours and closure sets in Zoom Contact Center can each be created, updated and deleted through six APIs that share one classic OAuth scope, `contact_center_operating_hours:write:admin`. That mapping comes from the classic scopes reference in the Zoom plugin of anthropics/knowledge-work-plugins. For viewing, the APIs List business hours, Get business hours, List closures and Get a closure set are associated with `contact_center_operating_hours:read:admin`.